Rosalind is the only in-house lawyer at a logistics company with warehouses in several states. In one week she has an offer to check, a firing to look over, a question about whether a driver is a contractor or an employee, a complaint to investigate and a policy to rewrite. Each answer depends on where the worker is located.

Employment Legal, a plugin listed in the Claude marketplace, covers this spread of work. According to its listing, it reviews hires and terminations for risk flags specific to the jurisdiction and classifies workers against the controlling state test. It also tracks leave deadlines before they are missed, runs internal investigations, and drafts policies with state supplements where the law differs. Rosalind can add it from the plugin's page at claude.com/marketplace/plugins/employment-legal, using the "Add to Claude" link.